Every export from the sales system lands in Andre's downloads folder as "report.pdf". He is a regional sales director who wants Claude to answer questions about quarterly figures, and he is about to upload several of these files unchanged.

Andre's destination is a project in the Claude app, a workspace whose knowledge base holds uploaded documents that Claude references across all of the project's chats. A best practice for projects is to give those documents descriptive names: "Q4-2025-Sales-Report.pdf" is the better choice over "report.pdf". Andre can rename each file to show its period and subject, and then upload it with "Add" or "+" under "Context" or "Files" on the project's main page. Clear names also suit a related habit, since mentioning a specific document in a question helps Claude focus its search.